A musician who scripts his sample library wants to delete a subfolder of his home directory whose name comes from another command. He's surprised that Claude Code treats the deletion as though it targeted the home directory itself:

```bash
rm -rf ~/$(cmd)
```

Claude Code is considering the case where `cmd` prints nothing. For a trailing command substitution after a critical path, it checks the path that would remain if the substitution expanded empty. Here that remainder is his home directory, one of the critical paths that Claude Code protects from `rm` and `rmdir`, along with others such as the filesystem root and the working directory.

The command therefore counts as a critical-path removal. Allow rules and `PreToolUse` hooks that return `"allow"` can't approve it, and the session's permission mode determines what happens to it.